**Q: How can I tell from the activity feed whether a Claude Code Security webhook covers private scan projects or only shared ones?**

Read the optional `scope` field on the `claude_code_security_webhook_created` activity, returned by `GET /v1/compliance/activities` in the Claude Compliance API. It says which scan projects in the webhook's workspace are covered:

- `"single_project"`: the project named in `scan_project_id`, whether shared or private.
- `"organization_shared_projects"`: any project while it is shared with the organization.
- `"all"`: any project, shared or private.
- `"unspecified"` is also a possible value.

Private projects are therefore covered under `"all"`, and under `"single_project"` when that one project is private. Records written before `scope` was introduced don't have the field, so a parser has to tolerate its absence. The value can also be null.